Two names in the Anthropic Python SDK, `text_stream` and `get_final_message()`, correspond to the two ways of using Messages API streaming. Looping over `stream.text_stream` hands each piece of Claude's text to the code as it arrives. Calling `stream.get_final_message()` lets the SDK stream internally and return one complete `Message` object, which suits code that has no use for the text until the end.

```python
client = anthropic.Anthropic()

with client.messages.stream(
    max_tokens=1024,
    messages=[{"role": "user", "content": "Hello"}],
    model="claude-opus-5-6",
) as stream:
    for text in stream.text_stream:
        print(text, end="", flush=True)
    # Alternative to the loop: message = stream.get_final_message()
```